An architecture studio's internal tool has Claude open PDF specifications, and the developer wants wording that leaves no doubt about which Python library is involved or how to get it.

For an Agent Skill, whose instructions live in `SKILL.md`, the explicit-dependency pattern has a fixed order: the install command first, the usage code second.

````markdown
Install required package: `pip install pypdf`

Then use it:
```python
from pypdf import PdfReader
reader = PdfReader("file.pdf")
```
````

The first line names the exact package, `pypdf`, so nothing rests on the assumption that a PDF library is already present. The code then shows the import and how to open a file.

The install step depends on the platform. Skills on claude.ai can install packages from PyPI and npm, whereas the Claude API offers no network access and no runtime package installation. A studio using the Claude API should verify in the code execution tool documentation that the package is available.